**I thought Zero Data Retention was the only thing that ruled out Claude Tag. We don't use it, but we do manage our own encryption keys. Are we fine?**

Zero Data Retention (ZDR) isn't the only exclusion. Claude Tag also isn't available to organizations with a customer-managed encryption (CMEK) policy, so if your key management is set up as a CMEK policy, your organization can't use it. A third exclusion covers organizations that have the HIPAA configuration applied to Claude Code (local mode) and Cowork (local mode). Any one of the three makes Claude Tag unavailable, so check for ZDR, a CMEK policy, and that HIPAA configuration before you plan a Slack rollout.